In its closing note, the cold-start-interview skill of Anthropic's law-student plugin (claude-for-legal repository) gives the student a conversational way to adjust their setup. The note says the student can always say "update my playbook to prefer X" or "change my escalation threshold to Y". According to the note, the relevant skill will then write the change. X and Y stand for whatever preference or threshold the student wants.